Oskar, on call for his team, finds that last night's automated review ended with neither its usual finish message nor its usual failure message. His alert searches the log only for the failure message, so it stayed quiet.

The job uses the Claude Agent SDK for Python. There, `ResultError` is raised when a run ends with a terminal error result, such as exceeding `max_turns` or `max_budget_usd`. A failure with no terminal result is different. A CLI process killed mid-run or a connection that never opens raises its own exception type, which escapes an `except ResultError` catch.

In the Claude Cookbook's scheduled repository reviewer, the failure line `REVIEW-CYCLE-INCOMPLETE` prints only inside that typed catch, so it does not appear in this case. The run still exits non-zero and never prints its completion line. Both failure classes share those two signals, so Oskar's alert should watch the exit status or the missing completion line.